**The `stream` parameter**

`stream` is a parameter of the Claude Messages API. When you create a Message with `"stream": true`, the response is streamed incrementally using server-sent events (SSE). Each event includes a named event type, such as `message_start` or `content_block_delta`, and associated JSON data. A request body with streaming turned on looks like this:

```json
{
  "model": "claude-opus-5-6",
  "max_tokens": 1024,
  "stream": true,
  "messages": [{"role": "user", "content": "Hello"}]
}
```